**`allowManagedModsOnly` and embedding apps (Claude Code 2.1.328)**

`allowManagedModsOnly` is an option of the policy plugin in Claude Code, Anthropic's agentic coding tool. Version 2.1.328 added support for apps that embed Claude Code to switch this option on. The embedding app does not get the final say, because an admin's managed settings still win.